**Q: I came across something called dpa-review in Anthropic's claude-for-legal repo. What does it actually do?**

The dpa-review skill belongs to the privacy-legal plugin, also called the Privacy Counsel Plugin, in the GitHub repository anthropics/claude-for-legal. It reviews a Data Processing Agreement (DPA) against your team's own DPA playbook. The skill detects whether your organization is the processor or the controller in the deal and applies the matching half of that playbook. As with every output of the plugin, the review is a draft for attorney review, not a legal conclusion, and a lawyer reviews, verifies and decides.